**I assumed Vulcan Technologies won its Virginia contract with a prototype built in Claude Code. Is that how it went?**

The prototype was made with Claude, but not with Claude Code. Vulcan's co-founders, Tanner Jones and Aleksander Mekhanik, started the company in April 2025 and had a prototype of their first product ready for Virginia's governor's office by May 1, 2025. They won the contract over established consulting firms. Jones, the CEO, described the process in Anthropic's November 2025 article on YC startups: "The entire prototype was made using Claude. This was pre-Claude Code. It was literally copy-pasting scripts into the web app, swapping out methods."